**The user-turn continuation prompt**

The user-turn continuation prompt asks Claude to pick up an unfinished response. It quotes the final text of that response in place of `[previous_response]`:

```text
Your previous response was interrupted and ended with `[previous_response]`. Continue from where you left off.
```

It replaces prefill, a partial assistant message for Claude to extend, which Claude 4.6 and later models and Claude Mythos Preview reject with a 400 error in the last assistant turn. There is one exception to using it: within error handling or incomplete-response handling, retry the request if doing so carries no UX penalty.